The claude-api skill captures the details that make Claude API code work well. Anthropic gives three examples of what it covers: which agent pattern fits a given job, what parameters change between model generations, and when to apply prompt caching. According to Anthropic, the result is fewer errors, better caching, cleaner agent patterns, and smoother model migrations.